Code execution has a container-hour billing model, but that model is set aside in Claude Managed Agents. Session runtime replaces it: Anthropic charges $0.08 USD per session-hour for the time a session spends in `running` status, and no container hours are billed on top. Tokens remain a separate charge at the model's rates. On Amazon Bedrock, AWS bills Claude Managed Agents usage, so Anthropic's listed rates don't hold there.